# Questions and Answers: Web Research for Trip Planning in the Claude App

**How much of a destination comparison can Claude take on?**
The Claude app can research several destinations and hand back a structured comparison spreadsheet without leaving the conversation. Done by hand, the same job typically takes hours, spread over multiple tools for searching sites, taking notes and organizing data.

**Why does web search matter for this kind of task?**
Travel facts do not hold still. Prices move, attractions change their hours, and conditions vary. With Web Search enabled, Claude looks up current information across multiple sources, and it does not have to fall back on older training data.

**Which details benefit most?**
Four kinds stand out: costs, seasonal weather, recent reviews and travel advisories. A traveler comparing June weather or hotel prices in Lisbon and Reykjavik is asking for exactly this type of information.

**How is web search turned on?**
That depends on which version of the experience a person has. Where the chat bar shows a Web Search toggle, it should be switched on before the research starts. In the new Claude experience the toggle does not exist, and Claude searches the web whenever it helps.

**Do research and spreadsheet building need separate requests?**
No. Claude works on both at the same time. A single prompt can lead to online research and to a spreadsheet file that includes formulas, embedded images and conditional formatting, which is styling that responds to the values in cells.